The Quick Probe Checklist in the RTMS 5-Minute Preflight Runbook, part of the partner-built Zoom plugin in anthropics/knowledge-work-plugins, includes mock or media probes of a Zoom RTMS pipeline. The probes should show three behaviors. Media sent before the start event is rejected. The start event, meaning an RTMS lifecycle event such as `meeting.rtms_started`, makes the pipeline active. Media sent after the start is accepted.